Two separate investigations in a Slack channel sometimes prove to be about a single bug, and Claude links them when that happens. Likewise, when an engineer posts an update, it reaches the workstream it belongs to. Both follow from the fact that conversations aren't walled off from one another, which is how Anthropic described Claude Tag, its Slack product, on August 13, 2026.